What a lawyer says about their IP practice may differ from what their templates and playbooks actually require. Setup of Anthropic's IP Counsel (ip-legal) plugin is designed to note such gaps. Claude is instructed to go through the shared documents, pull out the real enforcement thresholds, approval chain, brand watch settings and open source rules, and compare them with the stated positions. That instruction is a step in the plugin's `cold-start-interview` skill.